The Claude Agent SDK came to be used for tasks far beyond coding after its release and that of its GitHub integration, according to the Claude Agent SDK cookbook README. The README lists five kinds of agents that developers began building: research agents, data analysis agents, workflow automation agents, monitoring and observability agents, and content generation agents.